On a machine where the default AWS credentials are already configured, a Rust service that sorts maintenance tickets for an apartment-management firm isn't picking them up when it calls Claude through Amazon Bedrock. The developer had begun the client with `Client::builder()`, wanting to set a region.

That constructor is the cause. In the Claude API Rust SDK (`anthropic` crate, in beta), a cloud platform's `Client::builder()` doesn't look for credentials at all. The two entry points that do are the platform's `Client::from_env()` and `ClientBuilder::from_env()`, which find the default AWS or Google credentials.

Since this developer wants to set an option before building, the builder form fits:

```rust
let client = anthropic::platforms::bedrock_mantle::ClientBuilder::from_env()
    .region("us-east-1")
    .build()?;
```

This requires `cargo add anthropic --features bedrock`. Models found only on `bedrock-runtime`, such as Claude Opus 5.6, use the `bedrock` module, where the same rule about `from_env()` applies.